**Now that Claude Code has cloud sessions, should I just move everything there and stop running it locally?**

Keep both. A cloud session runs Claude Code on cloud infrastructure with code from GitHub, and some tasks suit that asynchronous style, while others are best run locally in Claude Desktop, your terminal, or your IDE. Cloud sessions fit well-defined tasks with clear requirements, bug backlog items you want handled in parallel, repositories you haven't cloned, and work you'd like to queue for later review. Local sessions are better when you expect to redirect Claude often, when the requirements are still unclear, when you have uncommitted changes in your local repository, or when you need immediate feedback.